Priya runs operations for a small logistics firm and wants an AI model to look up shipments in her carrier's online service. She has listed twenty operations to expose, and she worries that each one will end up with its own login code and its own way of reporting failures.

The mcp-builder skill in Anthropic's anthropics/skills GitHub repository covers this case. It guides Claude through building an MCP (Model Context Protocol) server, which lets LLMs interact with external services through tools. In Phase 2, Implementation, the step for core infrastructure comes before the step for individual tools. It calls for four shared utilities:

- an API client with authentication
- error handling helpers
- response formatting, in JSON or Markdown
- pagination support

Because the utilities are shared, Priya's twenty tools can draw on one client and one set of helpers.